Keeping caption controls in step with the session is handled through boolean events in the Zoom Video SDK for Web. In the transcription guide of the Zoom plugin for Claude, the caption UI is hidden when the host has disabled captions, which `caption-host-disable` signals. The language selector is disabled while the host has the transcription language locked and enabled otherwise, following `caption-language-lock`. Showing or hiding the caption UI as captions are turned on or off follows `caption-enable`.

```javascript
client.on('caption-host-disable', (isDisabled) => {
  if (isDisabled) {
    console.log('Host has disabled captions');
    hideCaptionUI();
  }
});
```